# Troubleshooting: Claude Opus 5 prints tool calls or `<thinking>` tags in its reply

**Applies to:** Claude Opus 5 on the Claude API, when thinking (the model's reasoning before it responds) is turned off with `thinking: {"type": "disabled"}`.

**Symptom.** The reply text contains something that looks like a tool call, or it contains `<thinking>` and other internal XML tags.

**Cause.** Claude Opus 5 can do either of these things when thinking is off.

**Why it matters.** A tool call written as text never executes, so the action that Claude meant to take does not happen. The text also remains in the conversation history, where later turns still carry it.

**Preferred fix.** Switch to adaptive thinking and choose a lower effort level. You get adaptive thinking by omitting `thinking` or by sending `{"type": "adaptive"}`, and you set the level with `output_config.effort`. These JSON request fields show one such combination:

```json
{
  "model": "claude-opus-5",
  "thinking": {"type": "adaptive"},
  "output_config": {"effort": "low"}
}
```

When a Claude API error message about the `"disabled"` or `"between_tools"` types says to "enable thinking", it means this same adaptive mode.

**If thinking must remain off.** Look through your prompts for any line that tells the model not to think, such as "Answer directly and do not think first", and delete it. Instructions of that kind raise the chance that internal tags appear in the text. The advice carries over to Claude Sonnet 5.5 when it runs with `thinking: {"type": "between_tools"}`, which is that model's way of turning thinking off.